A developer who maintains an open-source charting library has to change the same outdated function name in sixty files. He uses Claude Code in a terminal through Amazon Bedrock and wonders whether anything is designed for repetitive work of this kind, where one small action has to happen over and over.

Code Mode, an experimental Claude Code feature, is suited to it. When Code Mode is on, Claude combines related tool calls into one piece of JavaScript. Anthropic's changelog entry of November 23, 2026 says this suits jobs that need many tool calls, and the example it gives is an edit repeated across files, which matches his renaming task. Amazon Bedrock is one of the platforms where terminal sessions support the feature. He needs Claude Code version 2.1.331 or later, and he has to turn Code Mode on himself because it is off by default.